The Messages API isn't limited to the Claude API. It has stable status there and on six other platforms:

- Claude Platform on AWS
- Amazon Bedrock
- Amazon Bedrock (bedrock-runtime)
- Microsoft Foundry
- Claude Models on Google Cloud (Anthropic managed)
- Claude Models on Google Cloud (Google managed)

On each of them it provides direct model prompting access to Claude.